**Finding out what data an MCP server offers**

A client that wants to see which fixed-URI items a Model Context Protocol (MCP) server exposes, for example `calendar://events/2027-06`, needs an array of resource descriptors. It gets that array by calling `resources/list`, the method for direct resources. A client looking for URI patterns with parameters, for example `weather://forecast/{city}/{date}`, needs an array of resource template definitions instead. The method that supplies those is `resources/templates/list`.